Priya is one of two lawyers at a logistics company, and her mornings disappear into non-disclosure agreements. Most of them match terms the company has already accepted many times, yet each one waits in her inbox until she reads it. She wants the routine ones to go out for signature and only the unusual ones to land on her desk.

Claude Academy describes a use case for this called "NDA triage at scale," built on Claude Cowork. Claude screens each inbound NDA against the legal team's own playbook, the document that records the positions the team has already taken. An NDA that meets every standard is cleared and routed for signature. An NDA with off-standard terms goes to counsel with only the exceptions listed, so Priya reviews those clauses and leaves the standard paper alone.